**Adding a federation rule or viewing existing rules in the Claude API**

Seeing which workload identity federation rules exist is a matter of calling `GET /v1/organizations/federation_rules` on the Claude API, an endpoint named List Federation Rules. Making a new rule uses the same path with a different method, `POST /v1/organizations/federation_rules`, named Create Federation Rule. The caller authenticates in either case with an `org:admin` OAuth access token, because these Federation endpoints refuse Admin API keys.